**Does Claude's text editor tool send `delete` and `rename` commands?**

*I built a backend for the memory tool earlier and figured the command list would be identical.*

The lists differ. The Claude API memory tool, which stores files in a `/memories` directory, supports `view`, `create`, `str_replace`, `insert`, `delete` and `rename`. For the text editor tool (`text_editor_20250728`), `tool_use.input.command` is one of four values:

| `command` | Other inputs |
|---|---|
| `view` | `path`, optional `view_range` |
| `create` | `path`, `file_text` |
| `str_replace` | `path`, `old_str`, `new_str` |
| `insert` | `path`, `insert_line`, `insert_text` |

All four carry a `path`, and that value is untrusted model output. Resolve it to its canonical form and confirm that it stays inside your fixed project root before running any of the commands, including the read-only `view`.